**Protecting credentials from a Claude Code agent**

Keys used by Claude Code cloud sessions should never be stored as environment variables, says Anthropic's November 23, 2026 enterprise guide to securing coding agents. Owners should keep them on shared environments as Network secrets. Local sessions call for two other measures. Read deny rules block the credential files, and a masking feature allows a command to authenticate while the real value stays out of its hands. Admins set that credential masking through `sandbox.credentials` in managed settings.